The Claude Academy course "AI Fluency for Creative Work" accepts two outcomes as legitimate for a creator: "no AI" and "AI integration." The course cares about how the outcome was reached. A decision should be the result of analysis, carried out with the tools that the course introduces, and should not be a default. A learner may therefore finish the course using AI or not using it.